**Worked example: control characters in `_dump_str`**

The run1-toml difference report in Anthropic's code-migration-kit-with-claude-code examines two TypeScript ports of `encoder.py` from toml 0.10.2: Translation A followed the kit's rulebook, and Translation B was a scratch baseline. This example traces how the report handled a bug in the Python original.

*Step 1: run the original.* The report verified two failures in Python's `_dump_str`:

```
_dump_str('a\x01b')  →  "ax01b"      (escape backslash dropped)
_dump_str('\x01')    →  IndexError
```

An embedded control character yields malformed TOML. A leading one crashes the function, which was verified for `'\x01'`, `'\x1b[31m'`, `'\x00'` and `'\x7f'`.

*Step 2: choose between fixing and reproducing.* B corrected the bug. The report ruled that the port should reproduce it exactly, because the final parity gate compares behavior against the original. A "corrected" port would turn every control-character scenario into noise that masks real translation errors. The report still held the correction to be right on the merits and assigned it to a flagged post-parity patch.

*Step 3: test whether A met that standard.* For leading control characters it did not. A neither corrupted the string identically nor crashed; it emitted `"01xundefined"`. That row was ruled "both wrong".

A parallel judgment appears in the ruling on API surface. The report conceded that B's surface was better greenfield TypeScript design, yet ruled "rulebook right" for this migration's purpose, since grep-parity and scenario reuse depend on the surface. Rulebook section S0 (one class maps to one class) explicitly forbids that kind of improvement, and section S4 requires exact names and bans renames beyond case convention.